**Should my deploy pipeline treat `plugin_not_available` from the Claude Tag API as permanent? It's a `400`, so I'd normally never retry.**

That depends on timing. In the Claude Tag API (beta, Claude Enterprise organizations only), `plugin_not_available` means that an ID you added to a Bundle names no plugin that your organization can add. If the error arrives right after you upload the plugin, retry once the plugin's content scan finishes.

In other cases, check each ID in `error.details.plugin_ids` against the conditions for adding plugins. In Python, you can pull them from the parsed response:

```python
details = body["error"].get("details", {})
if details.get("error_code") == "plugin_not_available":
    print(details["plugin_ids"])
```